**Calling Get Review Case with curl (Claude API, beta)**

Get Review Case is the beta Claude API endpoint that reads one compliance review case, a record of messages that Anthropic flagged and sent to an organization to review. This curl command calls it at `api.anthropic.com`:

```bash
curl https://api.anthropic.com/v1/compliance/review/cases/$CASE_ID \
    -H 'anthropic-version: 2026-10-21' \
    -H "Authorization: Bearer $ANTHROPIC_API_KEY"
```

`$CASE_ID` holds the case ID (`rvc_...`), and `$ANTHROPIC_API_KEY` is sent as a bearer token. An Admin API key with the `read:compliance_review_cases` scope can make this call.